**`contract` on the `Artifact` tool (TypeScript Agent SDK)**

`contract` sets the runtime version that a published artifact page runs against, and it requires Agent SDK v0.3.235 or later. There are three ways to use it. Omitting the field keeps the artifact's current version, passing `"latest"` upgrades it, and passing a specific version string pins the page or rolls it back.

```typescript
contract?: "latest" | string; // field of ArtifactInput
```

The `Artifact` tool, which publishes local `.html` and `.md` files as hosted pages, is off by default in Agent SDK sessions. Publishing is not available to sessions authenticated with an API key.